A data analyst at a property management firm uses Claude to pull details from maintenance requests. He reads every output himself to see if it's right, and he suspects there is a faster way that he could still believe.

What he needs is a grading method for an eval, a test in which models' answers are checked and scored. Claude Academy's Introduction to Evals course lists three options. Code-based grading checks for an exact match or a key phrase. An LLM judge, a second model that decides whether an answer is right, suits answers that can be worded in more than one correct way. Human grading has a person read each answer, which is best in quality but slow and costly. The rule is to take the quickest method that is also reliable and scales, and he should make that choice field by field.